**Failing a deploy when a tool gets slow**

Sana, a site reliability engineer, reads latency summaries for an MCP (Model Context Protocol) server by eye after each deploy. Her test passes even when calls are slow.

In the MCP Inspector CLI, `--load` calls a tool repeatedly and concurrently and prints a latency and error-rate summary. A completed run exits `0` unless a threshold or baseline is set. The threshold flags are `--load-max-error-rate`, `--load-max-p50`, `--load-max-p95`, `--load-max-p99` and `--load-min-throughput`. With any of them, the CLI prints the summary and then exits `10` when the run breaches the limit.

```bash
mcp-inspector --cli <server> --method tools/call --tool-name get_weather --load --load-requests 200 --load-max-p99 500
```

`<server>` is the target, such as a URL with `--transport http`. To fail a run that is worse than a saved one, Sana uses `--load-baseline` with `--load-max-regression`, which also exits `10`.